A resumed session, set in the Claude Agent SDK for Python with `ClaudeAgentOptions(resume=...)`, starts a run with the previous pass's findings and everything the agent read already loaded. It suits a scheduled job that compares against everything the last pass saw. The Claude Cookbook scheduled reviewer recipe's example is a nightly dependency audit that flags only packages added or changed since the last pass. Most of the inventory the reviewer read never entered its reply, and resuming saves serializing all of it.